**Q: So I got a perfectly good answer back from Claude, but with the fallback middleware on I honestly can't tell whether my first-choice model wrote it or one of the backups did. Is there a way to find out?**

The response tells you. When you debug client-side fallback, the beta SDK middleware on Claude Platform that retries refused requests on your listed models, look at two parts of it: the `model` field and the `fallback` blocks. Read together, they show which models ran.

For a view of the individual requests, you can also register an SDK middleware after the fallback middleware, where it sees every request and can log each attempt.